# The retrieval pipeline in the Claude and MongoDB RAG tutorial

Vector search finds documents whose embeddings, numeric vectors that represent text, are similar to the embedding of a query. In the Claude Cookbook's Python tutorial on building a RAG system with Claude and MongoDB (March 6, 2024), this search is a MongoDB aggregation pipeline whose results later become context for Claude.

```python
pipeline = [
    {
        "$vectorSearch": {
            "index": "vector_index",
            "queryVector": query_embedding,
            "path": "embedding",
            "numCandidates": 150,
            "limit": 5,
        }
    },
    {
        "$project": {
            "_id": 0,
            "embedding": 0,
            "score": {"$meta": "vectorSearchScore"},
        }
    },
]
```

The first stage, `$vectorSearch`, does the searching. Its `index` field names the vector index to use and should correspond to the name entered when that index was defined. The `queryVector` field receives the embedding of what the user asked, held in `query_embedding`. The `path` field identifies the document field where stored embeddings live. Two numbers control the size of the search: `numCandidates` sets how many candidate documents are considered (150), and `limit` sets how many matches are returned (5).

The second stage, `$project`, shapes the output. Setting `_id` and `embedding` to 0 leaves those fields out, since later steps do not need them. The `score` entry adds the search score, taken from `vectorSearchScore`.

One condition links the pipeline to the index: the query embedding needs the same number of dimensions as the vector search index definition on MongoDB Atlas. The tutorial's definition sets 1536:

```json
{
  "fields": [{
    "numDimensions": 1536,
    "path": "embedding",
    "similarity": "cosine",
    "type": "vector"
  }]
}
```